An `AnthropicInvalidDataException` from the Anthropic C# SDK signals that a Claude API response doesn't match the expected type, which is a rare case. Its timing matters. Under default settings, the SDK throws nothing when such a response arrives. The exception appears only if the code directly accesses the mismatched property, so it points to the line reading that property rather than the line that sent the request.